Yusuf leaves a Claude Code background session updating dependencies overnight with no terminal attached. Another of his sessions may send it a note that needs his sign-off, and he has been setting an alarm so the request doesn't time out while he sleeps.

He can skip the alarm. When Claude Code's inbound default holds a cross-session message (text from another of his sessions), an approval dialog normally closes and drops the message after the `dialogExpiry` deadline, five minutes by default. While no terminal is attached to a background session, Claude Code leaves that dialog open past the deadline.

After Yusuf attaches, the limit matters again. If the dialog then stays unanswered for a full deadline period, Claude Code closes it and drops the message, so he should choose **Approve** or **Deny** soon after attaching.